# How to rename a Claude Tag Bundle credential with curl

A Bundle credential in Claude Tag is a secret that a Bundle holds for an outside service. Claude Tag adds it to the requests that a session sends to that service, and the session itself is not given the secret. The beta Update Bundle Credential endpoint of the Claude API changes such a credential while keeping its identifier.

**1. Check that the credential is not read-only.** The credential object carries a boolean `read_only` field. When it is true, the change is made in claude.ai instead of through this endpoint.

**2. Put both identifiers in the URL.** The call is a POST to `https://api.anthropic.com/v1/organizations/claude_tag/bundles/$BUNDLE_ID/credentials/$CREDENTIAL_ID`. The Bundle's identifier and the credential's identifier both belong in the path, and the JSON body holds the fields to change.

**3. Send the new name alone.**

```bash
curl https://api.anthropic.com/v1/organizations/claude_tag/bundles/$BUNDLE_ID/credentials/$CREDENTIAL_ID \
    -H 'Content-Type: application/json' \
    -H 'anthropic-version: 2026-10-21' \
    -H 'anthropic-beta: experimental-claude-tag-2026-10-21' \
    -H "Authorization: Bearer $ANTHROPIC_API_KEY" \
    -d '{
          "display_name": "Internal billing API"
        }'
```

The value of `display_name` is a single line of up to 255 characters. A rename does not need the secret, and everything omitted from the body, including `allowed_hosts`, `auth` and `path_prefixes`, keeps its current value.

Two kinds of update do require the secret: one that lets the credential match requests it did not match before, and one that changes a setting in `auth`. If you combine a rename with other fields and any one of them is refused, none of the fields is stored.